**The `:*` suffix in Bash rules**

`:*` is an equivalent way to write a trailing wildcard in a Claude Code Bash permission rule, so `Bash(ls:*)` matches the same commands as `Bash(ls *)`. Claude Code recognizes the form only at the end of a pattern. Anywhere else the colon is an ordinary character: `Bash(git:* push)` treats it literally and won't match git commands.

```
Bash(ls:*)          same as Bash(ls *)
Bash(git:* push)    literal colon, doesn't match git commands
```